Rockhopper states its point of difference in its Claude marketplace listing: the user's AI pulls the right version of a file and its full history automatically. According to Rockhopper, this replaces digging through folders and asking around to confirm what is current. The company also says users no longer need to switch tabs to find "which version is final" or "who changed this number."